Claude Sheets is a kind of Claude artifact that is in beta and available on paid plans. It is best for a spreadsheet with formulas that a person, their teammates and Claude edit together. A budget and a forecast are typical uses. A person can name Claude Sheets in a request, or describe the spreadsheet work so that Claude picks the kind of artifact that fits.